**`RouterQueryEngine` (LlamaIndex with Claude)**

`RouterQueryEngine` is a LlamaIndex component that takes a user query and sends it to one of several available query engine tools. The Claude Cookbook notebook "RouterQuery engine", published March 1, 2024, demonstrates it in Python with Claude as the language model. The tools behind the router can be different indices or query engines built over the same documents, or they can cover different documents altogether. This flexibility makes the pattern useful for multi-document search.